**Q: I started a Claude Code session in one repo and brought in a second folder with `/add-dir`. Now I'm sitting in that second folder. Will `--resume` find the session from here?**

On Claude Code 2.1.118 or later, it will. That release, dated April 23, 2026, made both `--continue` and `--resume` find sessions that added the current directory via `/add-dir`. From the added folder, you can run either of these:

```
claude --continue
claude --resume
```

You don't have to change back to the directory where the session began. If the session isn't found from the added folder, use `claude --version` to check whether your installation predates 2.1.118.